The clinical-trial-protocol skill in Anthropic's anthropics/healthcare repository builds its final protocol with one `cat` command that joins the three section files in order:

```bash
cat waypoints/02_protocol_foundation.md waypoints/03_protocol_intervention.md waypoints/04_protocol_operations.md > waypoints/protocol_complete.md
```

After the command runs, Step 5 has Claude verify that `waypoints/protocol_complete.md` was created successfully, then check its file size and line count to confirm that all content was included, and display the file statistics.